**If I write a PermissionRequest hook in Claude Code that always says yes, can it get around a deny rule someone put in the settings?**

Not by itself. A `PermissionRequest` hook runs when Claude Code is about to ask for permission to use a tool, and the `behavior` field of the `decision` object it returns carries the verdict: `"allow"` grants the permission and `"deny"` refuses it. An `"allow"` has a limit, though. Whatever a deny rule refuses stays refused, no matter what the hook returns.

The one exception involves a mod, which is a plugin that registers hooks as JavaScript functions that Claude Code calls in its own process. When a mod overrides the deny rule, the restriction on the hook's approval no longer holds.